**How a model switch gets credit for its part of a speedup**

Suppose the chosen result of an eval-based latency search on a Claude API workload changed the model, changed the effort setting and added caching. To learn how much of the gain belongs to each, the search runs the result again with only the model returned to the current setup's choice, then with only effort returned, then with only caching off. These runs share passes with the result, and the same is done for the other chosen result. Thinking and fast mode are handled like model and effort. The stage is called "Remove each kept change once".